**Troubleshooting: image requests that worked on the Claude API stop working on Amazon Bedrock**

*Symptom.* A Messages API integration that sends images to Claude ran correctly on the Claude API. After a move to Amazon Bedrock, some or all of the image requests no longer go through.

*Rule out the model first.* Vision, Claude's image input capability, exists on every Claude model, and Amazon Bedrock offers it for all models through the Messages API. Switching to another model is not the remedy, since no vision-specific model exists. Vision is also always on in the Messages API, so the capability itself is not switched off.

*Check the image source type.* Look at how each `image` content block supplies its picture. Amazon Bedrock accepts base64-encoded data alone. A block that uses a `url` source, or a `file_id` from the Files API, can't be used there. Fetch the image in the application, encode it as base64, and embed the result in the request.

*Check each image's encoded size.* The Messages API on Amazon Bedrock allows at most 5 MB per image. That figure refers to the base64-encoded form, so measure the encoded string and not the file on disk. Resize or crop any image that goes over.

*Check the request as a whole.* Amazon Bedrock also has a lower total request size. Several images that each pass the 5 MB test can still add up to too much, in which case send fewer images per request or make them smaller.